**I've used cron for years. For Managed Agents deployment schedules, I'm expecting ordinary five-field cron that follows the clock in whatever timezone is configured. Does that hold?**

That holds. A cron schedule in Claude's beta Deployments API is a 5-field POSIX cron schedule, and two types describe it. The params type, `BetaManagedAgentsCronScheduleParams`, uses literal wall-clock matching in the configured timezone, so the fields are compared with the time that clocks show in that zone. Its counterpart, `BetaManagedAgentsCronSchedule`, is likewise a 5-field POSIX cron schedule and additionally carries computed runtime timestamps. Cron is also the only form of recurring schedule that Managed Agents currently supports.